Ten exchanges into a language-practice chat, the app decides the learner has moved from beginner to intermediate Spanish. The developer would like to rewrite the tutor's standing instructions on the spot.

A Claude Managed Agents session does not allow that rewrite. Its configured `system` field is fixed for the session's lifetime, and so is its model configuration, including the `inference_geo` pin. `sessions.update()` reaches only `tools` and `mcp_servers` among the agent-configuration fields.

What fits here is the `system.message` event. Sent between turns, it appends system-level context to the session, such as a note that the learner is now at an intermediate level. The original `system` text stays in place and the new context is added to the conversation. If the app needs a different model or an entirely different system prompt, it creates a new session with the `agent_with_overrides` form.